Claude Code serves three roles among the engineers at Dust, the AI agent platform company. It is a day-to-day coding partner, it runs as a GitHub Action that reviews pull requests, and it turns well-scoped tasks into PRs that are ready for review. One Dust engineer also built a skill that pulls company context from Dust in the middle of a session.